A musician set up Claude years ago under an old college email address and has now opened a second personal account with his current one. He downloads his data from the first account and searches the second for an upload button that will restore his chats.

No such import exists. Data exported from Claude can't be brought into another personal Claude account, and Anthropic doesn't support migrating data between personal accounts. The export from Settings > Privacy is a copy of his conversation data and user data for him to keep.

Joining a Team or Enterprise organization is a different situation. There, much of a person's work can move into the organization's workspace without an export when the email address is the same. His two accounts are both personal, so that path doesn't apply.